**Q: I assumed every Claude SDK turns on tool runner streaming with a `stream` parameter like Python does. Can I write one guide for my whole team on that basis?**

That would cover only two languages. The tool runner, the beta helper that runs your tools and manages the loop with Claude, enables streaming in three different ways. Python and TypeScript take a request parameter, `stream=True` and `stream: true` respectively. C#, Java and Ruby leave the runner's creation unchanged and call a method on it: `Streaming()` in C#, `streaming()` in Java and `each_streaming` in Ruby. Go requires a dedicated constructor, `NewToolRunnerStreaming`, whose runner you iterate with `AllStreaming(ctx)`. Your guide can share one idea across all six: an outer loop over streams and an inner loop over each stream's events.